A team building a maintenance-report assistant for factories wants each factory to pay for its own Claude usage. The team's organization doesn't get its bill from Anthropic directly. Requests meant to charge a factory fail with 403 `permission_error`, with no error code attached.

The feature in play is linked billing, in beta on the Claude API, which lets an app bill requests to a customer's linked Claude organization. It depends on how the app builder's own organization pays. When Anthropic doesn't bill that organization directly, Anthropic can't bill customers on its behalf.

The team needs to bill customers from an organization that pays Anthropic directly. A codeless 403 `permission_error` has other causes worth ruling out too, such as sending a customer's access token to an endpoint that doesn't take it.